**What does the JSON-RPC exchange look like for listing a skill's folder on an MCP server?**

Under SEP-2640, the MCP Skills Extension (Final, created 2026-04-23), you send the directory's URI to `resources/directory/read`, provided the server has declared `directoryRead: true`:

```json
{
  "jsonrpc": "2.0",
  "id": 7,
  "method": "resources/directory/read",
  "params": {
    "uri": "skill://pdf-processing/templates"
  }
}
```

The result has `"resultType": "complete"` and a `resources` array:

```json
{
  "jsonrpc": "2.0",
  "id": 7,
  "result": {
    "resultType": "complete",
    "resources": [
      {
        "uri": "skill://pdf-processing/templates/invoice.md",
        "name": "invoice.md",
        "mimeType": "text/markdown"
      }
    ]
  }
}
```

Each item is resource metadata for one direct child of the directory. These are the same `Resource` objects that `resources/list` returns, so a client that already handles that method knows the shape. File contents are fetched separately with `resources/read`.